**I've used `json_object` mode for ages. Does it work when my OpenAI SDK code calls Claude?**

It doesn't. In Anthropic's OpenAI SDK compatibility layer for the Claude API, the one accepted form of `response_format` is `json_schema` with `strict: true`. Every other value returns a 400 error, and that covers `json_object` as well as `text`. Your schema must also stay within the JSON Schema limitations of Claude's structured outputs feature.

Watch where you place explanatory text while converting. The layer ignores `response_format.json_schema.description`, so guidance written there has no effect. Move it to a `description` inside `schema` itself.